# Review comments: a runbook for Claude Code behind a gateway

A platform team drafted notes on how Claude Code retries when its traffic passes through an LLM gateway or proxy. The reviewer corrected five lines.

> "Every 429 is retried."

Only temporary throttles are. A spend-limit `429` from a gateway isn't a throttle and gets no retry. Add that claude.ai subscription sign-ins also get retries for throttles that carry no plan quota headers. Before v2.1.199, only API key and Enterprise sign-ins did.

> "A 401 always stops the turn."

That is wrong when an `apiKeyHelper` script supplies the credential. On a `401` or `403` from the Anthropic API, direct or through the gateway, Claude Code re-runs the script and retries with its new output, within the full retry budget. A script that fails on the re-run produces "Your apiKeyHelper script is failing".

> "Wrong content-type from Bedrock clears up on retry."

Claude Code v2.1.208 or later makes no retry when an Amazon Bedrock streaming response has an unexpected content-type. Whatever gateway or proxy rewrote the first response would rewrite the next one the same way.

> "A success status means the non-streaming retry worked."

Check the body as well. If a non-streaming retry of a failed streaming request returns success without a Claude API message in the body, Claude Code stops there and ends the turn with that error.

> "Unanswered requests are re-sent until the budget runs out."

That holds only with `CLAUDE_CODE_RETRY_WATCHDOG` set. On connections where the first-byte deadline runs, a streaming request that never receives response headers is aborted at the deadline and re-sent within the retry budget. Without the variable, the turn ends with "No response from API" when the deadline also fires for a re-send.